**Mostly clicking, occasionally planning**

Many long computer use tasks consist largely of mechanical clicks, interrupted now and then by a harder decision: which tab to open, how to get past an unexpected modal, or whether to give up on a strategy. Anthropic's position, as of May 13, 2026, is that Opus-level reasoning helps at those points, and that bringing it in only then yields quality near what the stronger model would reach alone, with most tokens generated at the rates of the executor model that runs the loop. The Claude API feature for this pattern is the advisor tool (beta).